Lena, a QA engineer, is handed a newly written set of API rules for Claude Code and told that it works. The author tried it once, typing "review this API code," and saw the rules applied. Lena knows her teammates phrase things in a dozen ways, and she wants more than one lucky run.

What she holds is a skill, a folder with a `SKILL.md` whose frontmatter says when it triggers and whose body says what to do. The test for triggering is to ask Claude to do the relevant task in different ways and confirm that the skill loads each time.

Lena writes out varied requests: "add a route for refunds," "change the response of the orders endpoint," "generate an OpenAPI spec," "look over this handler." She runs each one in Claude Code and records whether the skill loaded. Skill invocations are logged in session traces.